**Notra plugin for Claude: which tools have "geo" in the name?**

The Notra plugin's page in the Claude Marketplace lists these GEO tools:

```
create_geo_prompt
create_geo_scan
create_geo_sequence
approve_geo_content_brief
delete_geo_prompt
delete_geo_sequence
delete_geo_competitor
```

Three of them are create tools, for prompts, scans and sequences. Another three are delete tools, for prompts, sequences and competitors. The remaining one, approve_geo_content_brief, is named for approving a content brief. Notra itself is listed under the tagline "Track AI search visibility" and says it helps teams understand how their brand appears in AI search.